`advisor_20260301` (the advisor tool) and `mcp_toolset` (the MCP connector) are the two Anthropic server tools on the Claude API that require a beta header. The advisor tool takes `advisor-tool-2026-03-01`. The MCP connector takes one of `mcp-client-2026-11-21`, `mcp-client-2026-09-15` or `mcp-client-2025-11-20`, and the value must be one that your platform accepts. Unlike most Anthropic tool types, `mcp_toolset` has no date suffix, because its versioning is carried in the `anthropic-beta` header.